**Ctrl-R and Ctrl+O in Claude Code**

Ctrl-R changed meaning across two Claude Code releases. Until version 1.0.113 it toggled the transcript; that release moved the transcript toggle to Ctrl+O and also deprecated piped input in interactive mode. Version 1.0.117 then gave Ctrl-R a new job: history search, for recalling previous commands the way bash and zsh do. The 2.0.0 release notes list the same shortcut again as "Ctrl-R to search history."